Dev is building an internal help agent and worries that it will search everywhere with no idea which system holds what. His company already keeps a list of services, a list of teams, a page of internal jargon and an onboarding note about where things live.

Those files are what anchors an "Ask the Company" agent in Claude Cowork. Dev drags the service catalog export, team directory, glossary and "where to find things" onboarding doc into one folder, then gives Claude access to that folder in the Claude desktop app:

```
Platform / ask-company
  service-catalog.yaml
  glossary.md
  team-directory.md
```

The folder's contents become the routing table, which the agent consults before searching anywhere else. The service catalog and team directory tell Claude where to look for an answer and who to point the asker to.